A bicycle manufacturer keeps a claude.ai project for each new frame, holding supplier PDFs and typed design notes. Its developer mirrors these projects to a shared drive and sends every attachment ID through one download function.

Project attachments in the Compliance API (Claude Enterprise only) come in two kinds, and each kind has its own route. A `project_file` attachment is handled exactly like an entry from a chat message's `files` array: Download file content streams the stored content, and Get file metadata describes it. A `project_doc` attachment goes elsewhere: Get project document content returns its plain text, and Get project document metadata returns only the metadata.

The mirror should read IDs from the project attachments endpoint and branch on whether each is a `project_file` or a `project_doc`. The existing chat-file code can serve the first branch unchanged.